**Scope inclusion strategy for MCP servers**

A scope inclusion strategy is the way a Model Context Protocol (MCP) server decides which scopes to list when it answers a request with an insufficient-scope error. MCP authorization version 2026-07-28, which covers HTTP-based transports, gives two recommendations. Servers SHOULD be consistent in the strategy so that clients get predictable behavior. Servers SHOULD also consider the impact on user experience when selecting scopes for the response, because misconfigured scopes may require frequent user interaction.